**Annotated listing: a compacting Messages API request in Python, argument by argument**

The listing below enables threshold compaction, the beta feature that has the Claude API summarize older context when input tokens reach a threshold. It uses the Python SDK and Claude Opus 5.6.

```python
client = anthropic.Anthropic()
messages = [{"role": "user", "content": "Plan a kitchen renovation with me"}]

response = client.beta.messages.create(                            # (a)
    betas=["compact-2026-01-12"],                                  # (b)
    model="claude-opus-5-6",
    max_tokens=16000,                                              # (c)
    messages=messages,
    context_management={"edits": [{"type": "compact_20260112"}]},  # (d)
)

messages.append({"role": "assistant", "content": response.content})  # (e)
```

(a) The method lives in the SDK's beta namespace, so the call is `client.beta.messages.create`.

(b) This is the beta header, `compact-2026-01-12`, with hyphens throughout, including inside the date.

(c) The value 16,000 is the minimum to use on Claude Opus 5.6. That model writes long summaries, and `max_tokens` caps the summary as well as the rest of the output. At the `xhigh` or `max` effort level the minimum rises to 64,000, with a streamed response.

(d) This entry in `context_management.edits` is the opt-in. Its spelling differs from the header in (b): `compact_20260112` has an underscore and a date with no separators.

(e) The full `response.content` goes back into the history, not just its text. When compaction has run, that content includes a `compaction` block holding the summary. A later request that carries the block causes the API to drop every content block before it automatically, so the renovation conversation resumes from the summary.